`time`, `metadata.original_time` and `metadata.logged_time` carry the timing of an Anthropic Compliance API Security posture activity mapped to the Open Cybersecurity Schema Framework (OCSF) 1.6.0. The first two derive from the activity's `created_at`: `time` is that RFC 3339 string converted to milliseconds since the Unix epoch and truncated to a whole number, and `metadata.original_time` is the untouched string. `metadata.logged_time` is the moment you stored the activity (`stored_at`), also in epoch milliseconds. With sample values:

```json
{
  "time": 1794495872517,
  "metadata": {
    "original_time": "2026-11-12T15:04:32.517208Z",
    "logged_time": 1794495910000
  }
}
```